Reading from top to bottom, the first page of an initiation report in Anthropic's equity-research plugin begins with a rating box and analyst details on the left and a stock price performance chart, numbered Figure 1, on the right. A gray header bar follows, then three or four detailed bullets, and finally a table of financial and valuation metrics. This arrangement is the Investment Update page defined by the initiating-coverage skill's report template in the anthropics/financial-services GitHub repository.